The portfolio-rebalance-review skill, part of Anthropic's Claude for Financial Advisors plugin, includes an execution feasibility check that Claude is told to run before finalizing a draft rebalance plan. Its rule is to flag practical trading issues and never silently assume them away. Fractional shares are one item on the check: where a computed share count comes out as a fraction, Claude notes it and suggests either whole shares or a dollar-based order, if the custodian supports one.